A music-royalty startup has a script that splits streaming reports across sixteen parallel workers and loads an 8 GB export into memory. Its developer wants Claude to run the same logic and asks what machine it would get.

The code execution tool gives Claude a sandboxed container with these specifications:

| Property | Value |
| --- | --- |
| Python | 3.11 |
| Operating system | Linux-based |
| Architecture | x86_64 (AMD64) |
| CPU | 1 |
| Memory | 5 GiB of RAM |
| Disk | 5 GiB of workspace storage |

Sixteen workers would all share that one CPU, and an 8 GB file exceeds both the memory and the storage. The developer should cut the export into smaller pieces beforehand and keep the code compatible with Python 3.11. A tool call that runs past the maximum execution time returns `execution_time_exceeded`.